An operations analyst wants a sense of how large the attachments are that colleagues drop into their coding work with Claude. His first idea is to sum every size he can find and call it the total.

The Compliance API gives him data, with limits. The `ccr_session_file_added` activity records that a user added a file to a Claude Code session, identified by `session_id` (like "cse_01HX..."). Its `size_bytes` field holds the size of the file in bytes.

```
GET /v1/compliance/activities?activity_types[]=ccr_session_file_added
```

Two gaps affect the sum. `size_bytes` is omitted when the size is not known, so a missing value should be stored as unknown rather than zero. Also, not every file added to a session produces this activity. His figure describes the recorded files with known sizes, not everything that was added.